**Trace link copied from a colleague has `default` in it. Keep that?**

Our team's API key belongs to a separate workspace, not the Default one. I want to print a link to each Claude Managed Agents session's trace from our C# tool.

**Answer.** No, swap it out. The `default` segment is right only when the API key is in the Default workspace. For a key in any other workspace, put that workspace's ID in its place. The Default workspace version looks like this:

```csharp
Console.WriteLine($"Trace: https://platform.claude.com/workspaces/default/agents/sessions/{session.ID}");
```

`session` is the object returned by the beta method `client.Beta.Sessions.Create`, and its ID ends the URL. In your case the segment after `/workspaces/` becomes your workspace ID, while the rest of the address stays the same.